**Design note: resolving IDs and sizing requests for a List chats client**

This note covers a client for `GET /v1/compliance/apps/chats`, the Claude API compliance endpoint that lists chat metadata and filters it for targeted compliance review. The client has two stages, one that looks up identifiers and one that queries chats.

**Lookup stage.** Each ID filter has its own enumeration endpoint:

| Filter | Where the IDs come from |
|---|---|
| `organization_ids[]` | `GET /v1/compliance/organizations` |
| `user_ids[]` | `GET /v1/compliance/organizations/{org_uuid}/users` |
| `project_ids[]` | `GET /v1/compliance/apps/projects` |

Organization identifiers need no conversion before filtering, because `organization_ids[]` accepts `org_...` IDs as well as organization UUIDs.

**Batching users.** The `user_ids[]` filter selects chats by the user who created them and holds no more than 10 IDs per request. A list of 25 users therefore needs three batches of 10, 10 and 5. The client must also guard against sending the request with the parameter left out by accident, since omitting `user_ids[]` turns the call into an org-wide query instead of a per-user one.

**Project filtering.** The client allows `project_ids[]` only when `user_ids[]` is also set, as the endpoint requires.

**Page size.** The `limit` parameter is a maximum number of results. The client validates it against the range of 1 to 1000 before sending, and leaves it unset when the default of 100 is acceptable. Because a page can hold fewer chats than `limit`, or none, while the response's `has_more` is true, the client uses `has_more` to decide whether to request another page.